The `anthropic-user-profile-id` header, `billing_policy` with `bill_to: "user_profile"`, and the `user-profiles-billing-2026-10-01` beta header together form a guard for Linked billing in the Claude Platform OAuth beta. Send all three on each request from a process where `ANTHROPIC_API_KEY` might be set beside a customer's OAuth access token. A user profile is the app's record that a customer's Claude organization is tied to. With the guard, a request that goes out with the API key either fails or bills the customer that the header names.